**Which tool? A decision guide for the IPGeolocation.io MCP Server**

The IPGeolocation.io MCP Server gives Claude 16 named tools. Together they cover user-agent parsing, astronomy data, timezone lookups and conversions, ASN (autonomous system number) data, abuse contact lookup, IP security and IP geolocation. The subject of a task points to the group of tools to consider.

**If the task is an IP or related lookup,** the candidates are `lookup_ip`, `bulk_lookup_ip` and `get_my_ip`, along with four more tools whose names begin with `lookup_`: `lookup_company`, `lookup_currency`, `lookup_network` and `lookup_asn`. The last of these matches the ASN area.

**If the task concerns IP security,** there are two tools, `check_security` and `bulk_security_check`.

**If an abuse contact is wanted,** the tool is `get_abuse_contact`.

**If the task involves timezones,** the server has `get_timezone` and `convert_timezone`, which serve lookups and conversions.

**If astronomy data is needed,** the choice is between `get_astronomy` and `get_astronomy_time_series`.

**If a user agent has to be parsed,** the options are `parse_user_agent` and `bulk_parse_user_agent`.

These groups account for every tool. Seven IP and lookup tools, three security and abuse contact tools, two timezone tools, two astronomy tools and two user-agent tools add up to 16.